Customer-managed keys, which are encryption keys that the customer manages, can be used by a security team on a Claude Enterprise plan to encrypt data from the Claude add-ins for Microsoft 365. Anthropic's December 16, 2026 announcement listed a second control beside it: organizations that use Microsoft Purview can choose which sensitivity labels are off limits.